# How to set the effort level in Claude Code

Effort is the Claude Code setting for how hard the model works on a task. Choose a method by how long the level should last.

**One session only.** Pass a level name to the `--effort` flag at launch:

```bash
claude --effort low
```

**The current session and later ones.** Four methods have this scope. The first is the `/effort` command, which has three forms:

```text
/effort          opens an interactive slider
/effort high     sets the named level directly
/effort auto     resets to the model default
```

The second is the `/model` command: while selecting a model, press the left and right arrow keys to move the effort slider. The third is your settings file, where `effortLevel` takes `low`, `medium`, `high` or `xhigh`. The fourth is an environment variable that takes a level name or `auto`:

```bash
export CLAUDE_CODE_EFFORT_LEVEL=medium
```

**One skill or subagent.** Set `effort` in the frontmatter of the skill's or subagent's markdown file. That value overrides the effort level while the skill or subagent runs.

Two cautions apply. A level chosen with `/effort` carries into your next session, so reach for the `--effort` flag when you want a level for a single run. The max level is the exception to persistence: it consumes enough resources that Claude Code treats it as session-only, so that it cannot be left on by accident. Max lasts beyond a session only when you set it through `CLAUDE_CODE_EFFORT_LEVEL`.